**Whole-drawing lists in the floor-view setup**

The floor-view setup of the Claude for Manufacturing `daily-production-report` skill follows its per-zone tables with three lists for the entire drawing. The first holds labels with no plausible asset, as in "Bandsaw: no asset by that name in the data". The second holds assets that no label matched, as in "HAAS-UMC-01 has no machine on the drawing". The third shows the unlabeled shapes and asks whether any of them is a machine. When both mismatch lists are empty, Claude is told to say so rather than omit them.